Claude Tag admins on Enterprise plans will be able to require review for everyone, Anthropic said on September 24, 2026. Review here means that a person sees Claude's response before it posts to the Slack channel when the request used their personal connectors, the tools connected to their own Claude account. Anthropic stated this as a future capability, at a time when personal connectors were rolling out on Team plans with Enterprise to follow.